Data analyst Farid pulls a day of Datadog metrics for a weekly report. The request raises no error, yet the numbers do not match the period he meant to query. The time values he sent are worth checking, because Datadog API timestamp units differ by endpoint.

The Datadog API reference in the `datadog-api` skill of Anthropic's claude-tag-plugins repository gives three rules:

- v1 endpoints generally want Unix seconds.
- v2 filter objects accept `now`/`now-1h`, ISO-8601, or Unix milliseconds.
- The `/api/v2/query/timeseries` body wants milliseconds.

The reference calls mixing these up "the most common silent-wrong-result bug," meaning the answer is wrong with no error to signal it. If Farid moved from `GET /api/v1/query`, whose `from` and `to` are Unix seconds, to `POST /api/v2/query/timeseries`, he needs to convert both values to milliseconds.